**I figured self-hosting needs a second beta flag on top of the general Managed Agents one, something specific to workers. What's it called?**

No second one is listed. For the prebuilt self-hosted workers in Claude Managed Agents, the list of required beta headers has a single value:

```text
managed-agents-2026-04-01
```

A beta header opens access to experimental features and new model capabilities ahead of their arrival in the standard Claude API, and this value is the one tied to the Managed Agents beta. The list has no additional worker-specific entry for the `ant` CLI worker or for the Python, TypeScript and Go SDK workers. The workers are in beta on every model, on the Claude API and on Claude Platform on AWS.